Before a rollout of Claude Desktop on 3P (third-party deployments), an infrastructure lead is choosing which product will sit between the app and the model provider. Her teams use many connected tools, and she wants one that won't drop what the app sends to load tool definitions only as needed.

The feature she is protecting is MCP tool search, which loads MCP tool schemas on demand. With it on, sessions put `tool-search-tool-2025-10-19` in the `anthropic-beta` header, use deferred tool loading, and send `tool_reference` content blocks.

Two gateways forward both the `anthropic-beta` headers and the `tool_reference` blocks: LiteLLM in passthrough mode, and Cloudflare AI Gateway. For LiteLLM, the statement holds for passthrough mode, so that is the mode to deploy. Tool search is one item among several gateway requirements; prompt caching, unbuffered streaming and error forwarding still need their own checks.